The `starting_at` query parameter selects which day the Claude Code Analytics API reports on. Despite the wording of its name, it doesn't open a range: metrics are aggregated daily, and the response covers only the date given. The value is a UTC date in YYYY-MM-DD format, and the parameter is required.

```bash
curl "https://api.anthropic.com/v1/organizations/usage_report/claude_code?\
starting_at=2025-09-08" \
  -H "anthropic-version: 2026-10-21" \
  -H "x-api-key: $ANTHROPIC_ADMIN_KEY"
```